When a construction supplier moves to a new parts-catalog vendor, Henrik wants one script to swap the service login and update which websites are permitted or barred for a Claude Tag Bundle. His Claude Enterprise organization already has an Enterprise Admin API key for Claude Tag work.

The Claude Tag API fits. On December 22, 2026, it added endpoints that manage a Claude Tag Bundle's service credentials and its allowed or blocked domains. They are in beta, they are for Claude Enterprise organizations, and each request requires the `experimental-claude-tag-2026-10-21` beta header.

Henrik may not need a new key. Existing Enterprise Admin API keys with the `write:claude_tag` scope can make these credential and domain changes, so he should confirm that his key has that scope. It also means that any other existing key holding `write:claude_tag` can change a bundle's credentials and domains.